Exactly one tool call per response cannot be enforced through `tool_choice` on Claude Sonnet 5.6, Claude Opus 5.5, or the other Claude models that reject forced tool use. That guarantee needed type `any` or `tool` to require a call, and those types return a 400 there. The upper limit survives: a Claude API request with `{"type": "auto"}` and `"disable_parallel_tool_use": true` gets at most one call, which may also be none.